Getting a Claude Enterprise MCP tunnel install working again after its requests suddenly fail comes down to either an Owner re-adding its certificate authority (CA) or the engineer swapping in a replacement, when the cause is a CA revocation. Such a revocation hits every install still using that CA with no delay. Before an Owner re-adds anything, ask whether the CA's key might be exposed; if it might, adding that CA again is never allowed.